**If I highlight lines in a gitignored file in VS Code, Claude Code never sees them, right? I use both the chat panel and the CLI in the terminal.**

That holds for the chat panel only. The Claude Code VS Code extension adds selected text to chat panel messages by default, but for two kinds of files it adds at most the path, not the text:

* Workspace files matching your `files.exclude` or `search.exclude` settings
* Files git ignores, provided VS Code's `search.useIgnoreFiles` and the extension's `respectGitIgnore` are both on, as they are by default

The Claude Code CLI isn't covered by this filter. When you run it in VS Code's integrated terminal, Claude can receive text you select in those same files.